**Rerunning `scripts/gen-proto.sh` for a different OpenShell release**

`scripts/gen-proto.sh` is the second step in switching the openshell-policy reference in anthropics/claude-quickstarts to another NVIDIA OpenShell release. First, copy the protocol definition files from the chosen release's tag into `third_party/openshell/`, the directory that holds the copies from tag `v0.1.2`. Then run the script again:

```
scripts/gen-proto.sh
```

The run regenerates the Python gRPC client in `src/cmapolicy/_proto/` from the newly copied files.